**How to get a branch ready for review in anthropic-sdk-rust**

The `CLAUDE.md` in the anthropics/anthropic-sdk-rust repository, home of Anthropic's Rust client library for the Claude API, gives contributors these steps.

1. **Find the target.** Pull requests go to the default branch, which is `main` in the public repository. Anywhere else, look the name up instead of assuming it:

```sh
gh repo view --json defaultBranchRef
```

2. **Rebase.** Move onto the current base before you ask for review. A stale base appears in the diff as unrelated changed files.

3. **Run what CI runs before you push.**

```sh
./scripts/lint
./scripts/test
```

While you work, you may call the tools behind these scripts directly for a quick, targeted check. A default run never calls a real endpoint, since any test that does is skipped unless an environment variable turns it on.

4. **Have Node for the mock server.** Where `./scripts/mock` exists, `./scripts/test` starts a mock API server on port 4010, unless one is already up or `TEST_API_BASE_URL` is set. To run the server alone, call `./scripts/mock`, adding `--daemon` to put it in the background. It serves `scripts/mock-spec.json.gz` unless you pass a spec path or URL.

5. **Check the scope.** A PR holds one logical change, and a large feature is split into stacked PRs. If this PR replaces another, close the old one with a link to the new one. Port a behavior change to the other SDKs and link the sibling PRs, or say why it is specific to this language.

6. **Write the description.** Say what was wrong, what changed and how you know it works. List every new public name, parameter and option. Call out behavior changes, wire-level changes, breaks in hand-written API, divergence from the other SDKs and anything you could not verify. Update it when a later commit changes the scope.